A freelance developer is quoting a fixed price to connect a marina operator's Claude organization to its monitoring tools. The draft estimate has a single line, "call the endpoints", and looks suspiciously cheap.

A production Compliance API integration involves three design choices that are independent of the endpoints, and each deserves a line in the quote:

1. **Feed consumption.** The Activity Feed is read either by window polling between `created_at.gte` and `created_at.lt`, or by cursor-driven incremental reads that persist a cursor between requests.
2. **SIEM correlation.** The output has to be matched with events in the client's security information and event management (SIEM) system, such as Splunk or Datadog. One join links `actor.user_id` to the identity provider's stable user identifier.
3. **Long-term storage.** Someone must decide where lasting copies of activity and content live. The feed retains activities for 6 years.